An elevator-servicing firm has standardized on Microsoft Foundry for its AI work. Its Java developer, who is building a tool that turns technicians' shorthand into readable job notes with Claude, started sketching her own adapter class for that platform.

The Anthropic Java SDK supplies one: `FoundryBackend`, published in `com.anthropic:anthropic-java-foundry`. With Maven, she keeps `anthropic-java` and adds this dependency at the same version:

```xml
<dependency>
    <groupId>com.anthropic</groupId>
    <artifactId>anthropic-java-foundry</artifactId>
    <version>3.27.0</version>
</dependency>
```

There are two ways to create the backend, `FoundryBackend.fromEnv()` and `FoundryBackend.builder()`. The resulting object is handed to `.backend()` when the client is built:

```java
AnthropicClient client = AnthropicOkHttpClient.builder()
    .backend(FoundryBackend.fromEnv())
    .build();
```